**The run is over and my Claude Managed Agents agent says it left results in `/mnt/session/outputs/`. That isn't a path on my machine, so how do I see what's there with plain cURL?**

Query the `/v1/files` endpoints. Files that the agent wrote to `/mnt/session/outputs/` during a session can be listed there and then downloaded. For the listing, put the session's ID in the `scope_id` query parameter and send three headers, one of which is the Managed Agents beta header:

```bash
curl "https://api.anthropic.com/v1/files?scope_id=$SESSION_ID" \
  -H "x-api-key: $ANTHROPIC_API_KEY" \
  -H "anthropic-version: 2026-10-21" \
  -H "anthropic-beta: managed-agents-2026-04-01"
```

Here `$SESSION_ID` holds the ID of the session that produced the files, such as `sesn_abc123`. Downloading is a second request, a `GET` to `/v1/files/$FILE_ID/content` for the file you want.